**Responding to changed or loaded files**

To reload settings dynamically after a configuration file changes, a Claude Agent SDK application registers a hook callback on `ConfigChange`. To see which instruction files enter the context, meaning `CLAUDE.md` or rules files, it uses `InstructionsLoaded`. To react to the modification, creation or deletion of a watched file, such as reloading configuration as project files change, it uses `FileChanged`. All three events are restricted to the TypeScript SDK, so Python code can't register callbacks for them.